**Q: Found what looks like a bug in Claude Code. Can I tell Anthropic without leaving the session?**

Yes. Use the `/feedback` command within Claude Code, which reports problems directly to Anthropic.

Before you send a report, it can be useful to run `/doctor` for a setup checkup and `/mcp` to check MCP server status. The GitHub repository at https://github.com/anthropics/claude-code is the place to look for known issues.

Account, billing, or subscription problems follow a different route. For those, contact Anthropic support, using the steps in the "How to get support" article on support.claude.com.